Timeouts in automated PR reviews or in Anthropic-hosted cloud sessions can mean that Claude Code is unable to reach your GitHub Enterprise Server instance. Suppose a Team or Enterprise organization (the plans that have GHES support) connects its self-managed GitHub instance, and Code Review then times out on a pull request. The thing to check is the firewall in front of the instance: it needs a rule that lets inbound connections through when they come from Anthropic's outbound IP addresses.